**Q: I keep hearing about running Claude Code from the command line. What do I need to have before I try it?**

Three things are required to use the Claude Code CLI, which is the version of Claude Code that runs in a terminal. First, you need a terminal or command prompt open. Second, you need a code project to work with. Third, you need a way to access Claude, and any one of these options is enough:

* a Claude plan that includes Claude Code
* a Claude Console account
* access through a supported cloud provider

If you go the subscription route, check that your plan is one that includes Claude Code. You don't have to combine the access options, so a Console account alone covers the third requirement.